**Hi! We run Claude Mythos 5.1 with `inference_geo` today and are trying out Claude Platform on AWS. Will that combination carry over?**

It isn't listed there. Data residency, the feature behind the `inference_geo` setting for where inference runs, names no Claude Mythos model on Claude Platform on AWS.

The platform does list these 14 models, the same for the Messages API and for Claude Managed Agents: Claude Fable 5.2, Fable 5.1 and Fable 5; Claude Opus 5.6, Opus 5.5, Opus 5, Opus 4.8, Opus 4.7 and Opus 4.6; Claude Sonnet 5.6, Sonnet 5.5, Sonnet 5 and Sonnet 4.6; and Claude Haiku 5.5.

Claude Mythos 5.1 is listed for data residency on the first-party Claude API and, for the Messages API, on Claude Models on Google Cloud (Anthropic managed).